Routing a policy gap to the right person requires knowing who owns each policy, and users should not have to rebuild that map from memory. So a user who has a spreadsheet, wiki page or table of contents linking policies to owners can paste it or share a file path for import. Anyone who answers 'no' is asked instead about storage location (Drive, SharePoint, Confluence or Notion), about any naming convention or index, and about ownership. These instructions to Claude come from Part 3 of the regulatory-legal plugin's cold-start-interview skill in Anthropic's claude-for-legal repository.